The DrugBank connector for Claude, which links Claude to DrugBank's Biopharma OS, queries data in read-only fashion. Four tools handle querying. `list_drugbank_skills` and `get_drugbank_skill` load usage guides, `explore_schema` returns the data schema, and `run_query` returns structured results. Writing is a separate capability, limited to the user's own DrugBank projects and done when the user asks for it.